An analyst at a company with centrally managed laptops opened `/config` in Claude Code to make unanswered questions continue on their own. A friend had described the option, but it was missing from her list.

The row is called **Question auto-continue timeout**, and it writes the `askUserQuestionTimeout` key to user settings. That key lets an idle `AskUserQuestion` dialog continue with the options already selected. Claude Code hides the row whenever managed settings, which an organization deploys, or the `--settings` flag already set the key. Either one would explain her missing row.

The key has user or managed scope. Without a managed or flag value, she could set it through `/config` or in `~/.claude/settings.json`, choosing `"60s"`, `"5m"`, `"10m"` or the default `"never"`.